**Tool descriptions for programmatic tool calling**

A tool description used with programmatic tool calling on the Claude API should state what shape the tool's result takes. In this feature Claude writes a script that calls the tool, and the result goes to that script, which has to parse it. A description for a `get_employee_hours` tool shows the pattern by naming the format, each field and each type:

```
Returns one engineer's hours for the month as JSON: {"name": str, "billable_hours": float, "utilization": float 0-1}
```

Write a description like this for every tool the script may call.